# Updating an API key through the Claude API

An organization's API keys can be edited programmatically with the Claude API's Update API Key endpoint. The request is an HTTP `POST` to `/v1/organizations/api_keys/{api_key_id}` on `https://api.anthropic.com`. The last part of the path, `api_key_id`, is a string holding the ID of the key to change, so the call always acts on one existing key.

The JSON body has two parameters, and neither is required:

| Parameter | Accepted values | Purpose |
|---|---|---|
| `name` | a string with minimum length 1 and maximum length 500, or null | the key's name |
| `status` | `"active"`, `"archived"`, `"inactive"`, or null | the key's status |

These two parameters define what the endpoint is for: renaming a key, changing its status, or both in one request. Because `name` has a minimum length of 1, an empty string falls outside the allowed range, and so does any string longer than 500. The status vocabulary is fixed at three words, so a value such as `"disabled"` is not one of the accepted choices.

When the update succeeds, the API answers with HTTP 200 and an `APIKey` object, which is the JSON description of the key. The example response for this endpoint carries eleven top-level fields: `id`, `created_at`, `created_by`, `expires_at`, `key_type`, `name`, `partial_key_hint`, `principal`, `scope`, `status` and `type`. The `type` field holds the value `"api_key"`. Both editable properties, `name` and `status`, appear in that object, so a caller can read them straight from the response to the update.